**`@claude review always` on a draft isn't reviewing my pushes**

*Commented `@claude review always` on my draft PR. Pushed twice since. No new reviews. Why?*

The subscription isn't active yet. In Claude Code Review, `@claude review always` starts a review and subscribes the pull request to reviews triggered by pushes. When you post it on a draft, that subscription takes effect only once you mark the pull request ready for review. Until then, automatic reviews skip the draft. If you want another review while it's still a draft, comment `@claude review` as a new top-level comment, since comment commands do run on drafts. Pull requests from forks are an exception: they need `@claude review` for each review even after `always`.